The verification check for the Claude Tag Notion connector is a single message. In a channel where the connector is on, start a new thread and ask:

```text
@Claude what can you access from this channel?
```

Claude replies with a list of what it can access, and Notion appears in that list once the connector is live.